**Gateway is running, but `/login` in Claude Code doesn't lead to it**

A successful rollout of Claude apps gateway on Cloud Run or GKE finishes only the server side. Developers who run `/login` in Claude Code still have no route to the gateway, because its URL isn't on their machines yet. An administrator closes that gap by using MDM, the organization's device management tooling, to push the complete managed settings snippet to every device. That snippet has to include the `parentSettingsBehavior: "merge"` opt-in along with the two login keys, `forceLoginMethod` and `forceLoginGatewayUrl`.